**Checking a Plugin Marketplace Before It Synchronizes into claude.ai**

A plugin marketplace can be held in a GitHub repository, with a `marketplace.json` file as its manifest, and synchronized into claude.ai. The Plugins API offers a way to test such a repository first. The Validate Plugin Marketplace Repository endpoint, `POST /v1/organizations/plugin_marketplaces/validate_repository`, checks whether a marketplace in a public GitHub repository would synchronize. It neither connects the marketplace nor stores it. A sibling endpoint, Validate Plugin Marketplace Archive, performs the check on a `.zip` of the marketplace directory.

Three questions are answered by the result. The first is whether `marketplace.json` is well-formed. The second is which plugins a synchronization would skip, and for what reason. The third is which plugins carry warnings.

The answer arrives as a `BetaPluginMarketplaceValidationReport` object whose `type` is `plugin_marketplace_validation_report`. Among its fields are `valid`, `commit_sha`, `ref`, `total_plugin_count`, `manifest_error`, `manifest_error_code`, `plugin_errors` and `plugin_warnings`. This object is a report and not a stored resource, so nothing in it can be retrieved after the response has been returned. The call also records nothing on the Compliance API activity feed. A team that wants a history of its validations has to keep the responses itself.

Only Claude Enterprise organizations can use the Plugins API, and that restriction covers this endpoint. Claude Platform (Claude Console) organizations cannot call it, and neither can organizations that have HIPAA readiness enabled.